**Briefing: "Memory and dreaming for self-learning agents" at Code w/ Claude 2026**

Among the sessions at Code w/ Claude 2026 was one titled "Memory and dreaming for self-learning agents." Its subject was Claude Managed Agents, and specifically how two things, memory and dreaming, turn those agents into self-learning systems.

The session description on claude.com names two topics that the talk walked through. The first was the set of design considerations for memory architectures. The second was dreaming, which the description presents as doing two jobs for an agent's memory: it verifies that memory and it enriches it. The timing is part of the description as well, since dreaming does this work between sessions.

The word "session" carries two meanings here. The talk itself was a session at the Code w/ Claude 2026 event, while the phrase "between sessions" describes when dreaming acts on memory. The description of the talk reads: "This session walks through design considerations for memory architectures and how dreaming verifies and enriches memory between sessions."

A recording is offered on the talk's page at https://claude.com/code-with-claude/session/sf-memory-and-dreaming-for-self-learning-agents.